# How to start a /math-proof:siege run in Claude Code

The siege skill belongs to the math-proof plugin for Claude Code. It works on one hard mathematics problem in rounds: a judge sub-agent writes questions and worker sub-agents answer them. The command has this shape:

```
/math-proof:siege [NAME=value …] <problem statement, or the path of a file holding it>
```

**1. Put any settings first.** A setting is a NAME=value token at the very start of the message, ahead of the problem. NAME is a word of two or more capital letters and underscores, and the value is a whole number, as in `MAX_ROUNDS=8 WAVE_DEEP=6`. DIR is the exception: its value is a path, quoted if it contains spaces.

**2. Pick a run directory, or accept the default.** DIR names the directory for the run. Without it, the skill uses ./math-proof-run under the current directory. Either way, the skill refers to the directory by its absolute path throughout.

**3. Give the problem.** You can type the problem in full or name a file. Once the settings are stripped, a single remaining line that is, as a whole, the path of an existing file becomes the problem file. In that comparison, surrounding whitespace and one pair of enclosing quotation marks are dropped, and backslash-escaped spaces count as spaces. The existence check is done with Read or Glob rather than the shell. Text that is neither an existing file nor something that could only be a file path is the problem statement itself, kept verbatim, line breaks included.

**4. Resume if the run stops.** Enter the original line again from the same directory, and the stopped run is picked up.